The bug that made a car-rental portal reject every agent notification is now fixed and deployed, but nothing is arriving. The developer wonders whether to start over with a fresh address, and whether the missed messages will pour in.

Starting over isn't needed. A Claude Managed Agents webhook endpoint (beta on the Claude API and Claude Platform on AWS, header `managed-agents-2026-04-01`) is automatically set to `disabled` in three cases: a `3xx` redirect, a URL that resolves to a non-public IP address, or sustained delivery failures. All three are reversible. Resolve the issue, then re-enable the endpoint in the Claude Console, unless you already replaced it with a new one.

The missed messages won't come. Events emitted while the endpoint was disabled aren't replayed, so list or fetch the affected sessions through the API to bring the portal's records up to date.